Counting distinct people was the plan at a ferry schedule app: a developer grouped records of Anthropic staff views by reviewer email to see how many employees were involved. His chart shows a single empty bucket.

The records come from Access Transparency, the Claude Platform capability that writes an `anthropic_access` event to the Compliance API Activity Feed when Anthropic personnel view covered content. It never reveals the individual employee. The `actor` object is identical on every event:

```json
{
  "actor": { "type": "anthropic_actor", "email_address": null },
  "accessor_department": "Safeguards"
}
```

A headcount is therefore impossible, but a breakdown by team works. The string `accessor_department` names the Anthropic team that performed the access, with `Safeguards` as one example. He regroups the chart on that field and drops the email column.